To make requests lighter, a fantasy-football advisor removes Claude's reasoning from "boring" middle turns, keeps the draft-day and latest ones, and sometimes restores a removed piece later. Requests to the Claude API on Claude Opus 5.6 begin failing.

Claude Opus 5.6 has preserved thinking, and each thinking block records the block it was produced after. A hole in the middle therefore invalidates every block past it, and the request fails the prefix check and can get a 400 error. Three patterns are allowed: omit the oldest blocks, omit the newest, or omit all of them. A block that has been left out must stay out on later requests, so the restore step has to go. Omission has a cost, since Claude loses that reasoning, and while a tool call is open, that turn's thinking should be sent back.